**Config repository: what an Owner needs before changing it**

The **Config repository** is the repository that holds a Claude Approvals organization policy, and an Owner of the Claude organization can pick another one. For a github.com organization, the Owner must first connect their GitHub account in the browser. That account must be a member of the GitHub organization that the policy applies to. Where the new config repository is owned by a different github.com organization, membership in both GitHub organizations is required.